Every ticket at a smart-thermostat maker drags along the entire email thread, signatures included. The developer sends all of it to Claude for routing, and she has been told that cutting the token count is now essential. She needs evidence that shorter inputs still route well.

Prompt efficiency is the criterion for this. It applies in situations where minimizing token count is crucial, and it assesses how well Claude performs with minimal context.

She measures routing accuracy while varying the amount of context provided. One run might include the full thread, another the first message alone, and a third just the ticket title and a brief description. The benchmark for ticket routing with Claude concerns that leanest version: at least 90 percent accuracy with only the title and a brief description.